**Worked Example: Clipping a Customer's Onboarding Problem with Fireflies**

Suppose that a user who has added the Fireflies connector to Claude types one of the listing's suggested prompts: "Clip the part where the customer describes their onboarding problem." The request involves finding a passage and then acting on it.

The finding step rests on what the connector supplies. Whether the call took place on Zoom, Google Meet, Microsoft Teams or another service that Fireflies covers, Claude has access to full transcripts with speakers and timestamps. AI summaries, action items, soundbites and meeting analytics are available too, and so are meetings still in progress. The tools for reading and finding this content include `fireflies_search`, `fireflies_fetch`, `fireflies_get_transcript`, `fireflies_get_transcripts`, `fireflies_get_summary`, `fireflies_get_soundbites`, `fireflies_get_analytics` and `fireflies_get_active_meetings`.

Clipping a soundbite is one of the actions that Claude can take, and the tool list includes `fireflies_create_soundbite`. The user might then want to change the meeting itself. Claude can share it or remove access, move it to a channel, or alter its privacy or title. The tool names that correspond are `fireflies_share_meeting`, `fireflies_revoke_meeting_access`, `fireflies_move_meeting`, `fireflies_update_meeting_privacy` and `fireflies_update_meeting_title`.

A transcript from another app can also be brought in by Claude. The connector's transcript tools are `fireflies_create_meeting_from_transcript`, `fireflies_add_transcript_part` and `fireflies_get_transcript_parts`.

Other prompts suggested for Fireflies ask for a catch-up on a missed standup, a report on a quarter's top sales objections, preparation for a call from past meetings and Slack threads, and a list of a month's feature requests with who asked.